When a task outgrows the 200K-token context window or the 64K-token output limit of Claude Haiku 4.5, the Claude Haiku family has one other current model with more room. That Active model offers 1M tokens of context and up to 128K output tokens. It is Claude Haiku 5.5, which the Claude API identifies by the alias `claude-haiku-5-5`.